**Which file version, bucket and key did an apply use?**

A customer who needs to know which version of the setup file was applied can read it from a Terraform output. For a customer-held Amazon S3 bucket with Enterprise Frontier Safeguards (EFS), that value is `TemplateVersion`, taken from `local.template_version`. The encrypting KMS key is identified by `KeyArn`, the bucket itself by `BucketName`, and the region shared by bucket and key by `BucketRegion`. These four values come in addition to the IAM role ARN outputs.